**Q: One of our people shows the role "Custom" in our Claude Enterprise member list. That label tells me nothing. How do I find out what she can actually get to?**

Look up her effective role. In Organization settings > Members, find her row, open the "⋮" menu on its right side, and choose "View effective role." That shows exactly what she can access.

The label is uninformative by itself because "Custom" means that the member's access is determined by her group memberships and by custom roles. "Custom" is a role option on Claude Enterprise plans, and you can select it when you set a member's role, including while adding someone new.